**Why a scripted Claude Code run can exit at startup**

When a non-interactive `claude -p` run or an Agent SDK session ends with an error right as it starts, one possible cause is that it could not reach the server that supplies its policies. Running without a person at the terminal does not exempt such a session from those policies. Both behaviors, receiving policies and exiting when the server cannot be reached at launch, apply to any Claude Code session that uses a sign-in through the Claude apps gateway.